**Q: I signed in to Claude for Outlook with my Claude account. Does it upload my whole mailbox somewhere and index it?**

No. The Claude for Outlook add-in keeps no server-side copy or index of your mailbox. That holds whether you connect directly to Anthropic or through a third-party platform such as Amazon Bedrock, Vertex AI, Microsoft Foundry, or an LLM gateway.

What leaves Outlook is the content Claude reads while working on your request. On a direct connection to Anthropic, that mailbox content becomes part of the prompt sent to `api.anthropic.com`, and standard API retention applies to it. If you ask for a summary of a long thread, for example, the emails Claude reads to write that summary are included in the prompt.